Authoring a schema, creating and updating records (CRUD), importing data in bulk, and running advanced queries and analytics are all parts of working with Dataverse. So are managing the lifecycle of solutions, administering environments, and handling security and access controls. Orchestrating these seven areas is the role of the specialized agent skills included in the Microsoft Dataverse plugin, as its listing in the Claude plugin marketplace describes them.